A developer looking on the Claude API for a way to merge duplicate memories, replace stale ones and surface new insights from an agent's old transcripts will find it under the Managed Agents API. The capability is still a research preview, and its list of required beta headers has two entries: `dreaming-2026-04-21` and `managed-agents-2026-04-01`. The job that does this work, reading one memory store and writing a separate output store, is called a dream.